**Worked example: reading an MCP subscription acknowledgment**

Under the Model Context Protocol (MCP) 2026-07-28 specification, a client asks for change notifications with a `subscriptions/listen` request. Suppose the server answers with this message:

```json
{
  "jsonrpc": "2.0",
  "method": "notifications/subscriptions/acknowledged",
  "params": {
    "_meta": {
      "io.modelcontextprotocol/subscriptionId": "listen-1"
    },
    "notifications": {
      "toolsListChanged": true,
      "resourceSubscriptions": ["file:///project/config.json"]
    }
  }
}
```

**Step 1: identify the message.** The method marks it as a `SubscriptionsAcknowledgedNotification`. A server sends one to confirm that the subscription is established and to state which notification types it agreed to honor.

**Step 2: find the subscription.** The ID `listen-1` appears under `io.modelcontextprotocol/subscriptionId`. No earlier server message may have carried that ID, because the acknowledgment MUST come first. Sending any notification on the subscription before acknowledging it is something the server MUST NOT do.

**Step 3: read what was granted.** The `params.notifications` object lists the honored types. This server accepted `toolsListChanged` and a resource subscription to `file:///project/config.json`. The object includes only types the server actually supports, so a requested type that is unsupported is left out.

**Step 4: work out what can follow.** Because `file:///project/config.json` is listed in `resourceSubscriptions`, the server can send `notifications/resources/updated` (`ResourceUpdatedNotification`) when that resource changes, telling the client it may need to read it again. Resources the client never opted in to produce no such message. The fields `promptsListChanged` and `resourcesListChanged` are absent, so the server has not agreed to report changes to its prompt list or resource list on `listen-1`.